Gareth's renovation research lives in thirty browser tabs, two group chats, and a paper notebook. He wants it in one file that he can change as decisions shift.

When Gareth uploads his design inspiration images to Claude and asks for a spreadsheet, Claude produces one that consolidates the research: style definitions, material options by category, price comparisons, and direct links. He can edit it as needed.

In the Claude Academy kitchen example, the result was a 4-sheet workbook. The Style Guide held a color palette with hex codes. The Material Database listed 22 curated options. Three Complete Packages covered budget, mid-range, and premium versions, and Investment Strategy & ROI contained financial projections with formulas.